**In a Claude Managed Agents memory store, can I archive a single memory? And how do I delete one of its old versions?**

Neither operation exists in that form. Memories, the entries inside a memory store, use `client.beta.memory_stores.memories` in Python, with `create`, `retrieve`, `update`, `list` and `delete`. They have no archive method, so `delete` is how you remove one.

Memory versions offer `list`, `retrieve` and `redact` under `client.beta.memory_stores.memory_versions`. A version can't be deleted or archived, and `redact` is the method provided in their place.

Go uses `New`, `Get`, `Update`, `List` and `Delete` on `client.Beta.MemoryStores.Memories`, and `List`, `Get` and `Redact` on `client.Beta.MemoryStores.MemoryVersions`. These beta endpoints use the `agent-memory-2026-07-22` header value, which the SDK sets.